# Decision Guide: Start in the Google File or Start in Claude?

Anthropic's October 6, 2026 release gave users two starting points for working on Google files with Claude. The Claude for Google Workspace add-on works from a sidebar next to an open file. The Google Docs, Sheets, and Slides connectors, released in beta alongside the add-on, let Claude create and edit Google files directly from Claude.

**Do you need a new file, or does the job span several files?** Anthropic says these are the cases in which starting from Claude makes most sense. Ask for a Google doc, sheet, or deck in the chat, or paste the link to an existing Google file, and Claude creates or edits it from there.

**Do you want to see the file while you chat?** With the connectors, the file opens in a pane beside the conversation, though only on supported setups.

**What can Claude reach from the chat?** Its access through these connectors matches the Google sharing permissions you already have.

**Are you on a Team or Enterprise plan?** An owner or primary owner must enable the Docs, Sheets, and Slides connectors first. Once that is done, turning them on lets you edit Google files from Claude.

**Will your Claude setup carry over to the file?** When you are signed in with your Claude account, the add-on's sidebar has the same models, connectors, and skills that you use in Claude. Connectors link Claude to services such as Google Drive, and a skill can hold a saved format and set of steps.